After a deployment, a helpdesk chatbot vendor finds that requests charged to customers fail with `403 user_profile_not_billable`. The new server was configured with an ordinary API key that isn't bound to any service account.

Linked billing, a beta capability of Claude Platform OAuth, lets an app charge Claude API requests to a customer's own Claude organization. It accepts two credentials: the app's operator service account (the service account chosen to operate the OAuth app) or a customer's access token. Any other credential is refused with this error. That includes an API key with no service account behind it, and a service account that operates no OAuth app, such as an operator that the vendor has since replaced.

The credential is the first cause to check. The vendor corrects the request so that it authenticates as the current operator service account or with the customer's access token. Asking customers to link again wouldn't fix this cause.